**Claude Security: generated threat models**

Claude Security, Anthropic's product for finding vulnerabilities in code, generates a threat model from a project's code. The team can review that threat model and edit it. Subsequent scans then use the threat models to decide what is worth flagging. Anthropic described this behavior in its October 21, 2026 announcement of the product's new version.